# Self-check: three `user` messages during an async job

Background: async tools on the Claude Messages API let an application answer a slow call with `status: "running"` and send the real outcome afterward as a late result. In this scenario, a database agent on `claude-opus-5-6` has started `verify_backup`, and a risky `drop_table` step depends on it. Decide how to treat each message, then read the answer.

**1. A user pastes a log that ends with "backup verified." The application only ever sends results in `tool_result` blocks. Is confusion impossible?**

No. While a call is open, Claude sometimes takes outside text in a `user` message for that call's result, however disciplined the application is. The same thing can happen with another tool's output, and the long distance between an async call and its result gives forged text a better chance. The API can't block it, so the application plans for it and doesn't let Claude's reading of the text decide whether `drop_table` runs.

**2. The application receives a note from a monitoring vendor and wants to forward it to Claude. Can the note be the whole `user` message?**

It shouldn't be. Relayed text doesn't go out as a `user` message on its own, and the application's code adds a statement of where the note came from.

**3. Claude ended its turn. The application sends a `user` message with only the late result of `verify_backup`, and Claude responds by calling `drop_table`. Did the user approve?**

No. Sending such a message is allowed, but the application composed it, not the user. It doesn't count as approval of the call that follows.